A solo advisor squeezes meeting prep into short gaps between calls, and she would rather answer several questions at once than be interrupted again and again. She asks how the question of which custodian accounts belong to a client family will reach her.

The Claude for Financial Advisors plugin from Anthropic addresses this in its rules for account-only systems, the systems whose records are accounts and their owners, with no household object to look up. The rules describe the question of which accounts belong as the household question the skill already asks, so it is not an extra step added on top. They also tell Claude that when another question is open, this one goes in the same message. If the skill is waiting on some other answer from her, the list of candidate accounts and the request to confirm them arrive alongside it.